**`retrieve`, `update` and `delete` on `client.organization.rbacGroups`**

These Anthropic TypeScript SDK methods address one RBAC (role-based access control) group at /v1/organizations/rbac_groups/{rbac_group_id}. `retrieve` reads the group with GET, and `update` changes it with POST; both return an `RBACGroup`. `delete` removes it with DELETE and returns a `DeletedRBACGroup`. Only `update` takes a parameters object after the group ID.

```ts
client.organization.rbacGroups.retrieve(rbacGroupID)              // -> RBACGroup
client.organization.rbacGroups.update(rbacGroupID, { ...params }) // -> RBACGroup
client.organization.rbacGroups.delete(rbacGroupID)                // -> DeletedRBACGroup
```